Whether an artifact works on a phone or in a browser depends on its creation date, and the dividing line is August 19, 2026. For Claude Cowork tasks running in the cloud, anything made on that date or afterward is supported on mobile, web, and desktop alike. An artifact made earlier is limited to desktop; this older type is called a live artifact.